**Grading errors flagged in clinical trial documents**

When an AI flags a possible error in a clinical trial document, a grader can ask whether the text itself proves the error, as with mismatched sample sizes in two places. A second test is whether a fix would alter the trial's rule for declaring success, its stated statistical power or its confidence interval widths. A third requires that the item look like an oversight; an explained choice, or one a careful author might reasonably make on purpose, fails. These are three of seven criteria in the example eval from Claude Academy's AI Fluency for Scientists (beta).